Writing code is only one way to build a record in the Model Context Protocol (MCP) project. A person who drafts specification text, improves documentation, triages issues, works on security, supports the community or moderates it earns the same credit as someone who submits code. No role treats one of these kinds of contribution as worth more than another, a rule set by the MCP Contributor Ladder.